**My Claude Agent SDK run died with `error_max_turns` halfway through a refactor. I assume the context is gone and I have to start over?**

You can keep it. A run that ends with `error_max_turns` or `error_max_budget_usd` can be resumed by session ID with a higher limit, and the agent continues with its earlier context. A single-shot `query()` call raises after yielding that error result, so catch the error before resuming. This Python code belongs inside an async function:

```python
session_id = None
try:
    async for message in query(
        prompt="Refactor the auth module to use JWT",
        options=ClaudeAgentOptions(max_turns=5),
    ):
        if isinstance(message, ResultMessage):
            session_id = message.session_id
except Exception as error:
    print(f"Session ended with an error: {error}")

options = ClaudeAgentOptions(resume=session_id, max_turns=10)
```

Pass those new options to a second `query()` call. TypeScript follows the same steps with `try`/`catch` and `resume: sessionId`.